Define, start, exchange events: this sequence is what stands in for a `while True` loop around `client.messages.create()` once an agent is on managed infrastructure. In Python with Claude Managed Agents (beta), defining is `client.beta.agents.create()`, starting is `client.beta.sessions.create()`, and the exchange pairs `client.beta.sessions.events.stream()` with `client.beta.sessions.events.send()`. The example assumes that `environment` and `task` already exist.

```python
# Stage 1: define
agent = client.beta.agents.create(
    name="Task Runner",
    model="claude-opus-5-6",
    tools=[{"type": "agent_toolset_20260401"}],
)
# Stage 2: start
session = client.beta.sessions.create(
    agent={"type": "agent", "id": agent.id, "version": agent.version},
    environment_id=environment.id,
)
# Stage 3: exchange events
with client.beta.sessions.events.stream(session.id) as stream:
    client.beta.sessions.events.send(
        session.id,
        events=[{"type": "user.message", "content": [{"type": "text", "text": task}]}],
    )
    for event in stream:
        if event.type == "session.status_idle":
            break
```